**We're drafting our 2026 plan. Which areas does Anthropic's agentic coding report tell organizations to focus on?**

Anthropic's 2026 Agentic Coding Trends Report names four areas that it says demand immediate attention from organizations planning their 2026 priorities:

1. Mastering multi-agent coordination, to handle complexity that single-agent systems cannot address.
2. Scaling human-agent oversight, using AI-automated review systems that focus human attention where it matters most.
3. Extending agentic coding beyond engineering, so that domain experts across departments are empowered.
4. Embedding security architecture in agentic system design from the earliest stages.

Together, the four cover how agents work with each other, how people supervise them, who gets to use them, and how the systems are secured.